For the third month running, the data team at Kwame's retail company is brushing against its AI spending cap, and the team lead has asked him to double it.

Claude Enterprise admins should investigate before automatically raising a group's limit. Time at limit on the Usage page shows when a group consistently approaches its limit. Kwame can then run a smart report scoped to that group, which shows what the spend is producing, or send the group a short survey to ask directly.

The findings decide the response. It might be a lower effort cap or clearer guidance about which model to use. If the report shows high-value work, he should raise the limit, because members at their limit are often an organization's top adopters.

To catch such patterns, he should review group consumption weekly during initial rollout and monthly thereafter.